**Q: How do I get rid of the internal help contact on our Claude Team plan, and what will members see afterward?**

In the Internal help contact section, click "Remove contact." Members then see your Primary Owner's name and email again in Settings > Account, as they did before a contact was set. Primary Owners and Owners on Claude Team and Enterprise plans can do this.

The internal help contact is the person or team members reach about access, seats, and features your organization manages. If you only want to point members to someone else, removal isn't needed: edit the Email and Name (optional) fields and save again.